The security model for MCP tunnels in Claude Enterprise has two sides: what a tunnel protects and what remains. An MCP tunnel carries Claude's calls to an MCP server, and it can also carry Claude's calls to an OAuth authorization server that only your network can reach. The model separates the protection that the tunnel supplies from whatever is left beyond it. The Security model reference topic describes both sides.